An authorization server can avoid both a registration endpoint and stored client records if the `client_id` it receives is itself an HTTPS URL. The MCP host hosts its client metadata at that address; the authorization server retrieves and validates what it finds there, then continues with the auth-code flow. This mechanism is the Client ID Metadata Document, or CIMD. The auth reference in Anthropic's mcp-server-dev plugin states that version 2025-11-25 of the MCP spec raised it to SHOULD (preferred).